# Questions and answers: first steps with Managed Agents in the Anthropic Terraform provider

**Which resource types configure Claude Managed Agents?**
There are eight: `anthropic_beta_agent`, `anthropic_beta_environment`, `anthropic_beta_vault`, `anthropic_beta_vault_credential`, `anthropic_skill`, `anthropic_beta_memory_store`, `anthropic_beta_memory` and `anthropic_beta_deployment`.

**Must they be recreated for every session?**
No. A single creation is enough, and they last across sessions. They are placed in the workspace that the provider acts in.

**What does `beta_` in a type name mean?**
Each type named that way calls a beta API.

**Do I have to supply beta headers myself?**
Only the extra ones. Any header required on every call to the API is sent by the provider. An additional header, for example one needed by just one argument, goes in the `betas` argument of that type. The option exists only where the type has a `betas` argument.

**Will my Admin API key work for these resources on the Claude API?**
It will not. Use a workspace-scoped Developer API key, a login with the default scopes, or a federation profile.

**Which scope should the federation rule have?**
The rule needs `workspace:developer`. Every other scope fails for Managed Agents resources.

**I signed in with `--scope org:admin`. Is that login a superset of a normal one?**
No. The flag replaces the default scopes, and the defaults are what these resources need from a login.

**My personal key is scoped to the organization, not to a workspace. Can it manage agents?**
Only when the provider block sets `workspace_id`, which names the workspace such a key acts in. The same rule covers an organization-scoped service account key.

```hcl
provider "anthropic" {
  organization_id = "00000000-0000-0000-0000-000000000000"
  workspace_id    = "wrkspc_00000000000000000000000"
}
```